Lena, a product manager at a language-learning company, has to write a prompt that gives feedback on student essays. She has stared at an empty editor for an hour. She also has no sample essays to test with and no way to tell whether a change helps.

Three Claude Cookbook recipes fit these problems in order. The "Metaprompt" (Anthropic, March 2024) is a prompt engineering tool that generates a starting prompt for a task, which solves the blank-page problem. "Generate synthetic test data for your prompt template" (Anthropic, August 2024) creates synthetic, or artificially generated, test cases for evaluating and improving a prompt template. "Building evals" (Alex Albert, March 2024) builds evaluation systems that measure and improve Claude's performance on key metrics.

Lena generates a draft prompt, creates test cases for it, and then measures the results with an eval.